**`strictKnownMarketplaces` in Claude Code**

`strictKnownMarketplaces` is a key in Claude Code managed settings, which administrators deploy as `managed-settings.json`. It is an array of the plugin marketplaces that plugins may come from. With the single GitHub entry below, plugins can come only from the marketplace in `acme-corp/approved-plugins`. That repository name is an example, and an organization replaces it with its own marketplace.

```json
{
  "strictKnownMarketplaces": [
    { "source": "github", "repo": "acme-corp/approved-plugins" }
  ]
}
```